Anthropic may drop a connection from an MCP tunnel's client at any moment, for example while deploying, and a Claude Enterprise install normally recovers without help. Fresh requests travel over a different open connection while the client reconnects. Three signs mean it's time to follow the steps for a tunnel client that never connects, which start with its `doctor` command: a steadily climbing `attempt` value, every connection down for over 1 minute, or a pod that loses its Ready state. The log names Anthropic's tunnel endpoints `relay`, so the routine event reads `relay disconnected, reconnecting`.